On Monday a category manager has a price change drafted for approval. By the time a supervisor signs off, a colleague has already altered that item's price. Applying the old draft would act on a number that no longer holds.

Anthropic's commerce-agents repository guards against this in the merchant agent, where every write is staged until a person approves it. At apply, the backend passes the ledger a `live_value` lookup, which returns an item's current value. A change staged against a value that has since moved is then refused at apply, with a note to re-stage it from the current value. In this case the supervisor's approval does not push the stale change through; the manager stages it again starting from the price the colleague set.